# Worked example: planning 15 tasks for a Claude Code agent team

A developer has 15 independent pieces of work for a new feature and wants to use agent teams in Claude Code. In this experimental feature, a lead session coordinates several teammate sessions. It is disabled by default, so the developer first sets `CLAUDE_CODE_EXPERIMENTAL_AGENT_TEAMS=1` in `settings.json`.

**Picking the headcount.** Most workflows should begin with 3-5 teammates, and 3 is a good starting point for 15 independent tasks. That works out to five tasks each, inside the range of 5-6 tasks per teammate that keeps everyone productive and lets the lead reassign work when someone gets stuck.

**Checking the breakdown.** The lead divides the work into tasks and assigns them automatically. Here it creates only four large tasks. Oversized tasks leave teammates working too long between check-ins, which risks wasted effort, so the developer asks the lead to split the work into smaller pieces. The target is a self-contained unit with a clear deliverable, such as one function, one test file or one review. Cutting much finer would backfire, because coordination overhead outweighs the benefit of tiny tasks.

**Assigning files.** Two of the new tasks touch the same file but belong to different teammates. Two teammates editing one file leads to overwrites, so the developer has the work redistributed until each teammate owns its own set of files.

**Holding the lead back.** Partway through, the lead begins implementing a task itself, which it sometimes does instead of waiting. The developer sends:

```text
Wait for your teammates to complete their tasks before proceeding
```